**Q: I'm drawing up a threat model for our agent. Who can influence its behavior once we mount a GitHub repository?**

Everyone who can commit to that repository. In Claude Managed Agents (beta), skills found in the root `.claude/skills` directory are instructions to the agent, and the platform loads them at session start with no review step. A commit that adds a skill or edits an existing one therefore changes what the agent is told.

List at least these paths in your model: a pull request from an outside party that gets merged, a compromised dependency, and any contributor with commit access. Draw the mounted repository inside the agent's trust boundary, the set of inputs trusted to direct the agent, and mount only repositories you trust.